An engineer maintaining a warehouse stock picker that renders in chat wants older copies to fade out and stop sending anything once a newer copy appears. She needs working code.

The `apps-sdk-messages.md` reference in the `build-mcp-app` skill (mcp-server-dev plugin, anthropics/claude-plugins-official) gives this pattern for MCP app widgets, whose earlier iframes stay mounted:

```js
let superseded = false;
const seq = Date.now() + Math.random();
const bc = new BroadcastChannel("my-widget");
bc.onmessage = (e) => {
  if (e.data?.seq > seq) {
    superseded = true;
    document.body.classList.add("superseded"); // opacity:.45; pointer-events:none
  }
};
bc.postMessage({ seq });

// Guard outbound calls:
function safeSend(msg) {
  if (!superseded) app.sendMessage(msg);
}
```

Every instance posts its own `seq` on the shared channel. One that hears a higher value marks itself superseded and adds a body class styled with opacity .45 and pointer-events none. Routing messages through `safeSend` means `app.sendMessage` runs only from an instance that has not been superseded.